**RollupRule: optional fields**

Beyond its required fields, the TRES Finance RollupRule object, which defines what a rollup rule aggregates, has thirteen optional ones. The tres-rollup-rules skill for Claude Code says they have safe defaults and should be set only when needed:

- `senderIdentifier`, `recipientIdentifier`
- `originalSenderPrefix`, `originalRecipientPrefix`
- `methodIds` (a list)
- `maxAmount`, `minAmount`
- `excludeFiat` (default false), `excludeInternal` (default false)
- `subtxType` (a FinancialAction enum value)
- `bufferInDays`
- `cutoffTime` (format "HH:MM")
- `rollupInternalTransfersOnly`

One of them in use, inside a rule:

```json
"methodIds": ["0x573ade81"]
```